# An email exchange about an audit key

**From:** Dana, organization owner
**To:** Marcus, primary owner
**Subject:** Key for the security audit

I tried to set up an Enterprise Admin API key for our Claude Enterprise security audit, but as an organization owner I can select only Compliance API scopes. The audit script reads members, plugins, connectors, and the IP allowlist. It should also pull usage reports and members' spend limits. Which scopes does it need?

---

**From:** Marcus
**To:** Dana

The scope meant for security audits is `read:org_audit`. It's read-only, and nobody but the primary owner can create a key with it, so I'll make the key.

That one scope handles most of your list. It calls:

- every read endpoint of Admin API user management, which is where members come from
- every read endpoint of the Compliance API
- every Plugins API `GET` endpoint
- every Connectors API `GET` endpoint, which is in beta
- the IP allowlist read endpoint, also in beta

Your last two items aren't included. `read:org_audit` doesn't cover the analytics APIs or the Spend Limits API. Usage reports need `read:analytics`, and spend limits need `read:spend_limits`. A single key can hold scopes from several APIs, so I'll select all three:

```
read:org_audit
read:analytics
read:spend_limits
```

You should also know that the key reads more than you asked for. Where the Compliance API is enabled, `read:org_audit` reads members' chats, files, projects, artifacts, and session transcripts. It can't change or delete anything, but whoever holds the key can read that content.